Step 3 of the "Stop running work" procedure is the point to reach before changing the dispatcher's proxy or address in self-hosted Claude Managed Agents on Kubernetes. At that step the dispatcher, which manages sandboxes, is stopped together with its sandboxes, and your servers are left running. Next, set up the new proxy or address and read a session through it. Go further only if the read returns `200`. This sequence belongs to network preparation for upgrades from 0.16.0 or earlier, and it matters because a running dispatcher can delete sessions' files when its route changes.